`pdftoppm` converts PDF pages to images, and the docx skill in the resume-generator demo (anthropics/claude-agent-sdk-demos) explains its options. `-r 150` sets the resolution to 150 DPI and can be adjusted to balance quality and size. `-jpeg` outputs JPEG, while `-png` outputs PNG. `-f N` names the first page to convert, `-l N` names the last, and the final argument is the prefix for output files.

```bash
pdftoppm -jpeg -r 150 -f 2 -l 5 document.pdf page  # Converts only pages 2-5
```